# Switching a tunneled connector from Tunnel OAuth configuration to split metadata

Claude Enterprise can learn the OAuth endpoints of an MCP server behind an MCP tunnel from a connector setting (**Tunnel OAuth configuration**) or from edited metadata documents (split metadata). The authorization server keeps its tunnel route under either method.

**Confirm that the move is safe.** Split metadata edits two documents, the authorization server's and the MCP server's, and all their readers receive tunnel hostnames afterward. If Claude Code on a member's computer, or another client on your network, signs in through them, stay on the connector setting, since those clients would be unable to sign in.

**Find the authorization server's document.**

| Situation | Edit |
| --- | --- |
| Usual case | `/.well-known/oauth-authorization-server` |
| Only OpenID metadata is published | `/.well-known/openid-configuration` |
| New `issuer` has a path such as `/realms/example` | `/.well-known/oauth-authorization-server/realms/example` |

**Assign hostnames by caller.** Claude's share (`issuer`, token, registration, and any revocation or userinfo endpoint) moves to the route's tunnel hostname. Browsers need a reachable `authorization_endpoint`. The MCP server needs to reach `jwks_uri` and any introspection endpoint. `S256` remains listed.

```json
{
  "issuer": "https://auth.abc123.tunnel.anthropic.com",
  "authorization_endpoint": "https://sso.example.corp/authorize",
  "token_endpoint": "https://auth.abc123.tunnel.anthropic.com/oauth/token",
  "registration_endpoint": "https://auth.abc123.tunnel.anthropic.com/oauth/register",
  "code_challenge_methods_supported": ["S256"]
}
```

**Replace the connector.** Once both documents are edited, an Owner removes the connector that has Tunnel OAuth configuration on and adds it again with the setting off. Members have to connect again. A server without a connector just gets one added with the setting off, and any other existing connector needs a 5-minute wait so that Claude rereads the metadata at the next sign-in.